`allow` in the `toolPolicy` of a `policy-only` entry has a narrow reach on a plugin server that Claude Code runs. In Claude Desktop on 3P, a `policy-only` entry in `managedMcpServers` connects to nothing and sets a plugin server's tool policy. For such a server, `allow` removes the prompt only in the Claude tab, in Manual mode. Its other limits are the ones listed for `permission` in `orgPluginSettings`.